**Seeing which part of Claude Code made each API call**

Felix wants to split his team's model requests into those from the main conversation and those from subagents. A colleague's query uses `query_source`, but on Felix's machine that column is empty.

In Claude Code tracing (beta), the `claude_code.llm_request` span records one API request. Its `query_source` attribute names the subsystem that issued the request, such as `repl_main_thread` or a subagent name, and it is gated by `ENABLE_BETA_TRACING_DETAILED`. The same gate covers `response.has_tool_call`, which is `true` when the response contained tool-use blocks.

Felix can use `query_source_safe` instead. Claude Code emits this bounded form whether or not detailed beta tracing is active, with values such as `repl_main_thread` or `agent.builtin.general-purpose`. In it, `:` becomes `.`, and user-named agents appear as `agent.custom`. Seeing those agents' names in `query_source` requires the gate.